An existing image that needs examining can be uploaded to Claude, which is able to view it and analyze it. The reverse request, making a new photo or illustration as an image-generation tool would, is something Claude does not do. For the upload side, the relevant Claude Help Center article is titled "Uploading files to Claude".